**Finding the protocol versions an MCP server accepts**

There are two places to read the protocol versions that a Model Context Protocol (MCP) server supports. If an error with code `-32022` has come back, its `data` field already holds the list, and that error is named `UnsupportedProtocolVersionError`. To ask the server directly while debugging a failed connection, call `server/discover`.